During an on-call shift, a site reliability engineer named Darnell finds a ticket that gives two identifiers, one for a tunnel and one for a certificate. He wants to know which Claude API request looks up that single certificate.

Get Tunnel Certificate does this. It is listed among the beta organization endpoints for MCP tunnels in the Claude API, and it is a GET request whose path takes both values:

```
GET /v1/organizations/tunnels/{tunnel_id}/certificates/{certificate_id}
```

Darnell puts the tunnel's identifier in place of `{tunnel_id}` and the certificate's identifier in place of `{certificate_id}`. The final segment matters: without it, the path becomes the one for List Tunnel Certificates. He should know, and mention in the ticket, that the Claude API reference marks Get Tunnel Certificate as **Deprecated**.